A developer's month-long Claude spending query works well, and he wants to add a breakout by the team label set on chats and Projects while keeping the same dates.

On the Claude API's beta Get Cost By Dimension endpoint, `GET /v1/organizations/analytics/cost`, he should recheck the dates first. Grouping by a tag has the same date-range limits as grouping by `claude_project_id`: the limit can be lower than 31 days, and `ending_at` can be required. For those limits, a `tags.claude_apps[<key>]` key, such as `group_by[]=tags.claude_apps[team]`, is treated this way:

- One such key counts as grouping by Project.
- Beside `claude_project_id`, it needs daily time buckets or none.
- Beside a Project tag (`tags.claude_project[<key>]`) or another `tags.claude_apps[<key>]` key, it counts as another dimension for the date-range limits, though not toward the maximum of 5 `group_by[]` dimensions.